**Q: Is "rate helpfulness 1-5" a good enough rubric for the model grading my Claude app?**

That is a vague scale, and an eval rubric should avoid those. A rubric is the set of criteria a judge model reads when grading outputs. Write it as concrete, checkable claims about the response, such as:

- "the response cites at least one source from the context"
- "the response does not fabricate API parameters"

Each claim names something the judge can look for in the output. This advice holds in both uses of a rubric: pointwise, where the judge scores a single output, and pairwise, where it picks the better of two candidates.